**Image inputs in the Claude API**

Image input is supported by Claude models in the Claude API. A single request can carry a picture together with a written prompt, and Claude answers with text based on what the picture shows. The Claude Cookbook tutorial "Getting started - how to pass images into Claude" (March 3, 2024) demonstrates this with `claude-opus-5-5`: given a sunset photo and the prompt "Write a sonnet based on this image.", the model returned a sonnet titled "Lighthouse at Dusk".